For a Python Claude Agent SDK agent on Modal to receive `ANTHROPIC_API_KEY`, the key has to be stored with Modal first. The Claude Cookbook recipe "Hosting your agent" begins with a one-time setup that launches a browser, which rules out a notebook cell and calls for a terminal:

```bash
pip install modal
modal setup
```

Next, the key is read out of `hosting/.env` and saved:

```bash
modal secret create anthropic ANTHROPIC_API_KEY="$(grep ANTHROPIC_API_KEY hosting/.env | cut -d= -f2)"
```

The result is the Modal secret called `anthropic`.